Three to five days is how long users of one learning platform say certain concepts usually take to understand from textbooks, and they report grasping them instantly with interactive features powered by Claude Sonnet. People who work with the visualizations also stay longer and ask more questions, which drives engagement and retention. These claims come from Richard Zhang, speaking in Anthropic's case study about Solvely, the company he co-founded.